# Code review: a Python loader for Claude Enterprise activity summaries

This function processes the parsed JSON body from the Claude API's `GET /v1/organizations/analytics/summaries` (Claude Enterprise plan, `read:analytics` scope). Here `store` is the team's own cache.

```python
def load(body, store):
    assert len(body["data"]) <= 100
    for row in reversed(body["data"]):
        if row["starting_at"] in store:
            continue
        store[row["starting_at"]] = {
            "adoption": round(row["daily_adoption_rate"], 1),
            "code_users": row["claude_code_daily_active_user_count"],
        }
```

**Remove the assertion.** The default `limit` is 100, but `limit` does not yet shorten this series. The endpoint currently returns everything, up to 366 entries, in one page with `next_page` always null.

**Reversing gives newest first.** `data` has one entry per day, ascending by date, so drop `reversed` for chronological order.

**Overwrite cached days.** Data typically lags by one day and may be revised by a few percent over the following days. Skipping stored days keeps outdated values.

**Handle a null rate.** When the request is scoped to an RBAC (role-based access control) group, `daily_adoption_rate`, `weekly_adoption_rate`, `monthly_adoption_rate`, `assigned_seat_count` and `pending_invite_count` are null, and `round(None, 1)` fails.

**Expect missing keys.** The `chat_`, `claude_code_` and `claude_design_` active user counts are omitted while the per-product breakdown is not enabled for the organization.

```python
def load(body, store):
    for row in body["data"]:
        rate = row["daily_adoption_rate"]
        store[row["starting_at"]] = {
            "adoption": None if rate is None else round(rate, 1),
            "code_users": row.get("claude_code_daily_active_user_count"),
        }
```